An unknown location or an unfamiliar device among a Claude account's logins calls for an immediate response: end that session at once, and think about changing the account password too. The session is ended with "Log out" in its three-dot menu (⋮), which does not sign the device out of Claude Code. That menu is in the Active sessions section of Settings > Account.